The MCP connector (beta, header `mcp-client-2026-11-21`) can omit images from Model Context Protocol (MCP) tools because of how a Messages API request or account is set up. It can do so when the tool returns the image after a fallback model takes over, when the request turns on tool result clearing, or when the request includes a tool or MCP server that the API recognizes as a health or finance service. Omission is also possible when the organization or workspace uses customer-managed encryption keys, Access Transparency, or zero data retention.